**Q: I'm getting null for `distinct_session_plugin_used_count` on some rows. I figure that's expected on aggregated data rather than a bug?**

Your reading is right. In the beta organization Analytics API of the Claude platform, the field is typed `number or null`, and it is null on aggregated rows where a distinct count cannot be computed. It appears in two objects, each covering a single plugin on a given day. In `BetaAnalyticsPluginClaudeCodeMetrics`, it counts the distinct Claude Code sessions in which the plugin was invoked. In `BetaAnalyticsPluginCoworkMetrics`, it counts the distinct Cowork sessions in which the plugin was invoked.

```
distinct_session_plugin_used_count: number or null
```